**Q: How do MCP servers show up on a newly created Managed Agents agent?**

They appear in the `mcp_servers` array of the agent object that Create Agent returns (`POST /v1/agents`, in the Claude API's Managed Agents beta, which needs the `anthropic-beta: managed-agents-2026-04-01` header). MCP stands for Model Context Protocol. In the sample response, each entry has three fields: a `name`, a `type` with the value `url`, and the server's `url`.

```json
"mcp_servers": [
  {
    "name": "example-mcp",
    "type": "url",
    "url": "https://example-server.modelcontextprotocol.io/sse"
  }
]
```

Note that `url` occurs twice with different roles: once as the value of `type`, and once as the name of the field that holds the address.